**Q: I'm writing a typed parser for the Claude Tag detach response. What exactly do `type` and `bundle_target_id` contain?**

Both fields belong to the `BetaClaudeTagDeletedBundleTarget` object that the beta Detach Bundle endpoint of the Claude API returns after it detaches a Bundle from a Slack channel or workspace. `type` is the literal `"bundle_target_deleted"`. `bundle_target_id` is a string that holds the identifier the Bundle Target had; Bundle Target identifiers start with `btgt_`. The object also includes a string field named `id`, which is deprecated and carries the same value, so your parser should take the identifier from `bundle_target_id`.